**Q: Coming from OpenAPI, I always write `nullable`. How do I allow null in a structured outputs schema on Claude Opus 5.6?**

Drop `nullable`. It isn't part of JSON Schema, and on Claude Opus 5.6 and Claude Sonnet 5.6 it returns a 400 in a schema for structured outputs, the Claude API feature that holds output to a schema. Put null in the type instead:

```json
{"type": ["string", "null"]}
```

When the field sits next to `enum`, `const` or `allOf`, use `anyOf` with `{"type": "null"}`:

```json
{
  "anyOf": [
    {"type": "string", "enum": ["celsius", "fahrenheit"]},
    {"type": "null"}
  ]
}
```

The first form suits a plain nullable string, and the second allows either listed value or null.